**Giving a Claude agent sight of its results**

An agent that cannot see the consequences of its own actions has no basis for knowing what it accomplished. That is Claude's starting position when it works as an agent, since it acts blind unless it can observe the environment around it. Developers who want an effective agent need to give Claude the means to make those observations and understand each result. The name for this concept, which is central to building agents with Claude, is environment inspection.